The shape of an instruction signals how much room it leaves Claude. Plain text guidance leaves the most, and in Agent Skill authoring it is the form for high freedom. Pseudocode, or a script whose parameters can be adjusted, narrows the options while allowing variation, and that is the form for medium freedom. A specific script that exposes few parameters or none leaves the least room, which makes it the form for low freedom. These three levels are a Skill's degrees of freedom.